Attaching clients, companies and staff to records in MyCase, 8am's legal practice management software, is covered by six tools available to Claude. Staff are linked with `add_staff_to_case`, `add_staff_to_event` and `add_staff_to_task`. Clients are linked with `add_clients_to_case` and `add_clients_to_company`, and companies with `add_companies_to_case`. For leads there is `convert_lead`. All seven belong to the 8am MyCase plugin listed in the Claude marketplace.